Next Monday, a developer starts rewriting the prompt of a Claude-powered app that turns gym goals into weekly workout plans. He worries about a familiar pattern: the rewrite saves nothing, someone suggests one more tweak, and the month disappears.

An eval-driven cost-reduction search prevents this with a pre-registered falsifier, a stopping statement written before the cleanup round runs. It reads along these lines: if the cleaned prompt does not come in under a named cost bar, the prompt lever is exhausted here, and the team says so.

He picks the bar, writes it into the plan, and then runs the cleaned prompt on the frozen model. A result above the bar closes the prompt lever with a recorded finding instead of inviting another round of edits at the same wall.